**My understanding is that ABC Legal's Service-Overdue-Nudger only drafts messages and a person approves them. Correct? And what is Charvis?**

Correct. The Service-Overdue-Nudger drafts tiered daily outreach messages for human approval. It works the tier-1 layer of ABC Legal's operational backlogs, meaning the repetitive first pass that a person would otherwise do. Charvis is a different agent in ABC Legal's operations: a review agent that checks completed service jobs. According to Anthropic's August 2026 customer story on the company's Claude Managed Agents deployment, Charvis agreed with the compliance team about 98% of the time.